**Attributes of Claude API MCP client spans**

MCP client spans, which the Claude API emits for messages to an MCP server, have these OpenTelemetry attributes:

| Attribute | Value |
| --- | --- |
| `mcp.method.name` | MCP method |
| `mcp.protocol.version` | MCP version sent with the message |
| `anthropic.mcp.server.name` | Server's `name` in the request's or agent's `mcp_servers` |
| `gen_ai.tool.name` | Tool name, only on `tools/call` |
| `jsonrpc.request.id` | JSON-RPC `id`, absent on notifications |
| `server.address` | Host in the server's `url` |
| `server.port` | Port in `url`, or the scheme's default |
| `network.protocol.name` | `http` |
| `network.transport` | `tcp` |
| `rpc.status_code` | JSON-RPC error `code`, such as `-32602`, if returned |